Two engineers at a slide-deck startup are designing one authorization module for two jobs: connecting customers through Claude's Linked billing, and letting people log in with a Claude account. They disagree about whether the login half needs separate rules.

Much can be common code. Signing in with Claude (in beta) shares its endpoints, client authentication, token requests, lifetimes, and redirect URI rules with Linked billing, all described in the general OAuth endpoints and parameters reference. Sign-in also has rules of its own, and wherever the two differ, the sign-in rule governs sign-in requests. For example, a sign-in request omits `connection_type`, `connection_auth_target`, and `user_profile_id`. Its refresh rules also replace the billing ones: each refresh returns a new `refresh_token`, and the old one stops working with no grace period. The module should branch at those points.